Kenji, new to building with language models, got a query back from Claude and waited for the results to appear. Nothing happened, because he expected Claude to fetch the rows itself.

In the Claude Cookbook notebook "How to make SQL queries with Claude", which uses `claude-opus-5-5` and the Anthropic Python SDK, Claude only writes the SQL. Running it is the job of the application code. With `conn` as the `sqlite3` connection, `cursor` as its cursor and `sql_query` holding Claude's generated text, the notebook finishes like this:

```python
results = cursor.execute(sql_query).fetchall()
for row in results:
    print(row)

conn.close()
```

`cursor.execute` runs the query on the SQLite test database, `fetchall()` collects the matching rows, and the loop prints each one. For a question about Engineering salaries, the notebook printed `('Jane Smith', 75000)` and `('Emily Brown', 80000)`. Kenji should call `conn.close()` when he is done with the database.